**Q: We have five Google Cloud projects, and three of them will send user profile IDs to Claude Models on Google Cloud (Google managed). Is linking one of them enough?**

No. Linking is per project: each Google Cloud project that sends user profile IDs (the IDs that attribute a request to an end customer) must be linked, so in your case all three. Link them to the organization that creates your user profiles, and afterward tell your Anthropic account team which projects you linked.

Two cautions apply before you start. If you offer zero data retention (ZDR), find out how to keep ZDR off a Google Cloud project before linking one for end customers who aren't eligible. Also choose the organization carefully, since you can't unlink a project yourself.